**Claude Code before v2.1.296: failed history reads during teleport**

Versions before v2.1.296 handled a failed read of a cloud session's conversation history in a misleading way during teleport, the action that pulls a cloud session into the terminal. Claude Code didn't retry the read. After the failure it could open the session with an empty conversation and report success, instead of printing `Failed to fetch session from Sessions API: Failed to fetch session logs`.